`"jwks": { "type": "discovery" }` is the mode to use when creating a Claude federation issuer for Idira Secure Workload Access (SWA). The issuer registers your SWA trust domain's issuer URL for Workload Identity Federation. This example, for tenant subdomain `acme` and trust domain `prod.example.com`, holds the values you enter in the Claude Console wizard or send to the Admin API:

```json
{
  "name": "swa-prod",
  "issuer_url": "https://acme.secretsmgr.cyberark.cloud/api/swa/trust-domains/prod.example.com",
  "jwks": { "type": "discovery" }
}
```